**Q: I expected `onHostAskUnmute` to be listed with the audio callbacks for the Zoom Video SDK on Linux. Isn't that where it belongs? I'm also after the recording and live stream events.**

The Linux API reference in the partner-built Zoom plugin puts it elsewhere. Within `IZoomVideoSDKDelegate`, the session event interface, `onHostAskUnmute()` is grouped under recording and takes no arguments. Its two neighbors are `onCloudRecordingStatus`, which passes a `RecordingStatus` and an `IZoomVideoSDKRecordingConsentHandler*`, and `onUserRecordingConsent`, which passes an `IZoomVideoSDKUser*`. The live stream group holds one callback, `onLiveStreamStatusChanged`, which receives the `IZoomVideoSDKLiveStreamHelper*` (the RTMP live streaming helper) and a `ZoomVideoSDKLiveStreamStatus`.

```cpp
// Recording
virtual void onCloudRecordingStatus(RecordingStatus status,
                                   IZoomVideoSDKRecordingConsentHandler* pHandler) = 0;
virtual void onUserRecordingConsent(IZoomVideoSDKUser* pUser) = 0;
virtual void onHostAskUnmute() = 0;

// Live Stream
virtual void onLiveStreamStatusChanged(IZoomVideoSDKLiveStreamHelper* pLiveStreamHelper,
                                      ZoomVideoSDKLiveStreamStatus status) = 0;
```